**Hook improvements in Claude Code 2.1.326**

PreToolUse hooks, which answer tool calls in Claude Code, were improved in version 2.1.326. When more than one hook answers a tool call, a hook's `updatedInput` rewrite is kept better and now runs in more cases. If a PreToolUse hook exits 127, the error says that its check may not have run. The transcript changed as well: hook failures appear in red instead of grey, a hook that stops Claude appears in yellow, and the reason is shown under them.